The PlanetScale plugin for Claude handles advice as well as data access: a user can ask about database design and about migrations. Two of the example prompts in its Claude marketplace listing show this, "Help me design an index strategy for this query pattern" and "What's the best way to run this schema migration safely on PlanetScale?"